Tomasz wrote a general contract summarizer last quarter, and now a real estate client wants a version that handles only subleases. He has rewritten the user message but left the role description as a generic legal analyst.

He can tailor the system prompt as well. The system prompt is the text passed in the `system` parameter of a Claude API request, and here it describes the role Claude takes. The Claude Cookbook's sublease summarizer narrows it to the specialty and the document type. In the Python SDK, with `prompt` holding the instructions and the agreement text:

```python
response = client.messages.create(
    model="claude-sonnet-5-5",
    max_tokens=8192,
    system="You are a legal analyst specializing in real estate law, known for highly accurate and detailed summaries of sublease agreements.",
    messages=[{"role": "user", "content": prompt}],
    stop_sequences=["</summary>"],
)
```

The Cookbook's general version only says "a legal analyst known for highly accurate and detailed summaries of legal documents."